`anthropic.advisor` becomes a reserved name in Claude Managed Agents (beta) once an agent's advisor is enabled. The advisor is the model the primary thread consults mid-turn, turned on through the `advisor` member of the `multiagent` block. While it is enabled, listing an agent whose name is literally `anthropic.advisor` returns a 400 error.